**Do I have to record myself before I can try the Claude Cookbook's ElevenLabs voice assistant notebook?**

No recording is needed to follow it. The Python notebook "Low latency voice assistant with ElevenLabs" fakes the user's side by having ElevenLabs text-to-speech say "Hello, Claude. " with the `eleven_v3` model. The `convert` call returns audio in chunks, which are written into an in-memory `io.BytesIO()` buffer:

```python
import io

audio = elevenlabs_client.text_to_speech.convert(
    voice_id=VOICE_ID,
    output_format="mp3_44100_128",
    model_id="eleven_v3",
    text="Hello, Claude. ",
)
audio_data = io.BytesIO()
for chunk in audio:
    audio_data.write(chunk)
```

In this code, `elevenlabs_client` is an `elevenlabs.ElevenLabs` client and `VOICE_ID` is the `voice_id` of an ElevenLabs voice. The `audio_data` buffer stands in for user speech and is what gets transcribed for Claude.